**Telling 403 errors apart when archiving a service account**

*I've been integrating with the Claude API for a while, and I want proper error handling on the service account archive call. Are there specific 403 cases, and where in the body do I find the code?*

Two error codes are listed for the beta Archive Service Account endpoint (`POST /v1/organizations/service_accounts/{service_account_id}/archive`): `api_key_requester_unconfirmed` and `sandbox_egress_restricted`. Both arrive with HTTP status 403, so the status alone does not distinguish them. Read `error.details.error_code` in the response body, which holds the code as its value.

Your handler should cover other failures too. Like any method in the Claude API, this one can also return the general HTTP errors.